**Q: Our engineers keep connecting all sorts of MCP servers to Claude Code. As the admin, what are my options for reining that in or handing out a standard set?**

Claude Code gives administrators five controls for MCP servers: the managed settings keys `allowedMcpServers`, `deniedMcpServers`, `allowManagedMcpServersOnly`, and `managedMcpServers`, plus a deployed `managed-mcp.json` file.

Together they cover three approaches. You can restrict which MCP servers users are able to add or connect to. You can deploy a fixed set of servers. You can also provide remote servers to every user alongside the servers they configure themselves.

Managed settings take precedence over local developer configuration, and you deliver them from the Claude admin console, an MDM system, or a file on disk.